Partway through a large review, you may realize that the agents are working from the wrong request and want all of their threads to quit. In Claude Managed Agents (beta), these threads belong to a workflow run, meaning one execution of a program that the session's agent wrote to run many agents. Your client can list, read and stream them like other child threads. Ending their work happens at the level of the run: ask the agent to stop the workflow run.